Sensitivity label blocking is set up by Owners and Primary Owners of a Claude organization on an Enterprise plan. They connect their Microsoft Entra tenant and then choose, in Claude Organization settings, the Microsoft Purview labels that Claude should not work with. The result is a single list, and it covers both the Claude Office add-ins for Excel, PowerPoint, Word, and Outlook and the Microsoft 365 connector.